**The "Submit Expense Report" example workflow**

"Submit Expense Report" is a made-up five-step workflow in Anthropic's May 13, 2026 article "Best practices for computer and browser use with Claude", whose guidance covers the Claude 4.6 family and Opus 4.7. The recording enters an amount of 150.00. A user later asks, "Submit my expense report for the team lunch ($85.50)". The playback service builds a prompt from the demonstration context, all five annotated screenshots and the new request's values, and Claude adapts amounts and descriptions to the current task. For a workflow whose input token count makes this impractical, Anthropic advises compacting it before using it as an example.